**Where do I find docs for the GoodMem plugin without leaving the chat?**

The GoodMem plugin, which provides memory infrastructure for AI agents, includes three slash commands for documentation:

```
/goodmem:help
/goodmem:mcp
/goodmem:python
```

Run `/goodmem:help` for setup guidance. The `/goodmem:mcp` command gives the full reference for the MCP tools, of which the plugin exposes 41 across 10 functional namespaces. For Python SDK documentation, use `/goodmem:python`. That last command relates to the usage mode in which Claude generates Python scripts with the GoodMem SDK to build RAG pipelines and retrieval applications.